**Telling Claude whether a tool call succeeded**

Success or failure, output, and the call being answered all fit into one block in a Claude API `user` message. To point at the call, copy the `id` from Claude's `tool_use` block into `tool_use_id`. To pass output, fill the optional `content`. To flag a failed tool or an invalid call, add the optional `is_error` with the value `true`; a successful result can leave it out. The block's `type` is `tool_result`.

```json
{"role": "user", "content": [{"type": "tool_result", "tool_use_id": "toolu_01A09q90qw90lq917835lq9", "content": "15 degrees"}]}
```